# Field by field: a Messages API request after /claude-api migrate

The `migrate` subcommand of the `claude-api` Agent Skill updates a codebase for a newer Claude model. These notes go through the parts of a Messages API request that it treats, with the conditions for each.

**`temperature`, `top_p`, `top_k`.** With Claude Opus 4.8 or Claude Opus 4.7 as the target, all three are removed as a breaking parameter change.

**`thinking`.** A configuration built on a token budget is converted to adaptive thinking, another breaking parameter change:

```text
thinking: {type: "enabled", budget_tokens: N}
```

becomes

```text
thinking: {type: "adaptive"}
```

**`thinking.display`.** On Claude Opus 4.8 and Claude Opus 4.7, an application that surfaces reasoning to its users is opted back into thinking summarization with `thinking.display: "summarized"`. This counts as silent default handling, and it applies when users see the reasoning.

**`output_config.effort`.** Here the skill offers a recommendation: a starting point suited to the target model, a step called effort calibration. For Claude Opus 5, an example is the default, `high`. For coding and agentic use cases on Claude Opus 4.8 and Claude Opus 4.7, the suggestion is `xhigh`.

**The assistant message.** Prefill is the pattern in which the code supplies the beginning of the assistant's message. Where applicable, the skill replaces that pattern with structured outputs. The qualifier matters: the conversion is not described as covering every prefill.